**We're going from six test documents to thousands. How do we keep the cost of pulling entities out with Claude down?**

Start with the model. Haiku is cheap enough to run knowledge graph extraction over large corpora, and the Claude Cookbook knowledge graph pipeline uses `claude-haiku-5-5` for this high-volume, schema-constrained work.

Then add prompt caching, which cuts costs further by caching the repeated part of your requests. It helps when your extraction schema and instructions stay fixed from one document to the next. Cache the system prompt and the schema, and you pay full price only for the text of each document, which is the part that changes between calls.